**Q: A plugin marketplace we list in Claude Code's managed settings updated on its own in Claude Desktop. How do we freeze it?**

The automatic update came with Claude Desktop v20.24353.0 (2027-01-05). For third-party (3P) deployments, that release made the plugin marketplaces listed in Claude Code's managed settings update by themselves in Code sessions.

Either of two steps prevents it. You can add this to the marketplace's entry:

```json
"autoUpdate": false
```

Or you can pin the marketplace to a commit. The first step is set on the entry itself, so repeat it for each marketplace that you want to hold still.